**Agent SDK, want to stop `rm -rf` before Bash runs it. What does my hook return?**

Use a programmatic `PreToolUse` hook, a callback that checks a tool call before it runs. In the Claude Agent SDK, returning `hookSpecificOutput` with `permissionDecision` set to `"deny"` blocks the call, and `permissionDecisionReason` gives Claude the reason. In Python:

```python
async def audit_bash(input_data, tool_use_id, context):
    command = input_data.get("tool_input", {}).get("command", "")
    if "rm -rf" in command:
        return {
            "hookSpecificOutput": {
                "hookEventName": "PreToolUse",
                "permissionDecision": "deny",
                "permissionDecisionReason": "Destructive command blocked",
            }
        }
    return {}
```

The final `return {}` is not an approval. An empty dict, or an empty object in TypeScript, makes no decision, so that command goes through the normal permission flow.